**Q: Vocabulary rules for Claude Code's explanations in "Ship Your First Managed Agent"?**

There is one. The workshop's CLAUDE.md, in the anthropics/cwc-workshops repository, tells Claude Code to use the exact names of the Claude Managed Agents platform whenever it explains things. The listed names are:

- agents
- environments
- sessions
- events
- skills
- custom tools
- multiagent
- threads
- memory stores
- session outputs

One place the rule applies is the end of each part, where Claude Code gives three short bullets and one of them names the Managed Agents concept that the part uses. For Part 2, the team of investigators, the platform term is "multiagent". For Part 3, which gives the agent memory, the term is "memory stores".